How much will it cost to find out whether a change makes a Claude application faster? Two inputs answer that in advance. One is the number of tokens involved, read from the application's logs or derived from its code. The other is the up-to-date price list for the Claude API. Combining them gives an expected spend, and that estimate matters because benchmarking against the live API is billed. The billed measurement being priced this way is called a timing run.